A platform architect is writing a briefing for her director, who asks a blunt question: who decides when part of the Model Context Protocol (MCP) specification is retired, delayed or brought back, and can anyone overrule them?

The MCP Feature Lifecycle and Deprecation policy assigns these roles. Core Maintainers approve five kinds of decision: deprecations, removal timing, extensions, restorations to Active, and expedited removals, which shorten the twelve-month window for an active security risk. They act under the MCP governance decision process, and their approvals are subject to Lead Maintainer veto. Her briefing can add that proposals come from a wider group, since any contributor may propose a deprecation, extension or restoration in a sponsored Specification Enhancement Proposal (SEP). When an SDK drops a removed feature is a separate matter, set by that SDK's revision-support policy.